Two questions about running the Model Context Protocol (MCP) project received formal answers in the same proposal: how leadership passes on when a Lead Maintainer departs, and how the project's governance structure can be changed. The answers took the form of a Succession section and an Amendment section written for the MCP Governance document. Both come from SEP-2085, "Governance Succession and Amendment Procedures", which was created on 2025-12-05. Its status is Final, which means it stands as a historical record and omits anything changed after finalization.